An operations engineer at a design marketplace has just frozen a seller's account in the company's own system. The seller's record in the Claude API still describes the account as active, and he wants the two to agree.

That record is a user profile, which represents an entity the platform serves through the API. Its account status sits inside `external_user_details`, the details that the platform states about the entity. The beta Update User Profile endpoint changes it with one request to the profile's `uprof_...` ID:

```bash
curl https://api.anthropic.com/v1/user_profiles/$USER_PROFILE_ID \
    -H 'Content-Type: application/json' \
    -H 'anthropic-version: 2026-10-21' \
    -H "Authorization: Bearer $ANTHROPIC_API_KEY" \
    -d '{"external_user_details": {"account_status": "suspended"}}'
```

Only `account_status` is replaced; other details remain. The `external_user_details` parameter is not accepted under the legacy `user-profiles-2026-03-24` and `user-profiles-2026-08-18` beta headers.